**Comparison: Claude for engineers at Doctolib and Claude for non-coders at monday.com**

Doctolib and monday.com both appeared, alongside Delivery Hero, in the Code with Claude London session "Building AI-native at enterprise scale: monday.com, Doctolib and Delivery Hero." Going by the session's description, the two companies put Claude in front of very different groups of people.

| | Doctolib | monday.com |
|---|---|---|
| What is deployed | Claude Code | Claude, built into the product |
| Where it is deployed | The entire healthcare engineering organization | Inside monday.com's product |
| Who it reaches | The company's engineering organization | Users who have never written code |
| Verb used in the description | "governs" | "ships" |

Doctolib's case faces inward. According to the description, the company governs Claude Code across all of its healthcare engineering organization, so the audience is Doctolib's own engineering group.

At monday.com the direction is outward. The description reports that the company ships Claude within its product, where it reaches people with no experience of writing code.

These differences match the way the session was framed. Its description presents the three companies as among Europe's fastest-scaling tech companies and says that they made three different bets on Claude. The session dealt with what each one built and where it broke. It also took up how the companies stay ahead of a model that changes every few months.